**Where did `roles` and `name` go in RBAC responses?**

*Claude Enterprise org. Our sync job reads `roles` from groups and `name` from roles. Both are gone on API version `2026-10-21`.*

On `2026-10-21`, Anthropic's role-based access control (RBAC) endpoints for Claude Enterprise organizations stop returning three old fields, and no error flags the change:

- **Groups** (create, list, retrieve, update): read `role_ids` where you read `roles`.
- **Group members** (list, add, remove): read `rbac_group_id` where you read `group_id`.
- **Roles** (list, retrieve): read `display_name` where you read `name`.

You noticed two of them, so search the job for `group_id` as well if it handles membership. Newer SDK and `ant` CLI releases send this API version by default, which means an upgrade alone can bring the change in.